Halfway through porting a museum audio-guide script generator to the beta Messages endpoint, a C# developer runs a bulk rename that puts `Beta` in front of every Claude API type. Several of the renamed types no longer resolve.

The rename assumes a pattern that the Anthropic C# SDK doesn't follow. As of Anthropic 13.1.0, the prefix in `Anthropic.Models.Beta.Messages`, the namespace used with `client.Beta.Messages.*`, is inconsistent. These types keep their plain names: `MessageCreateParams`, `MessageCountTokensParams`, `Speed`, `Display`, `Effort`, and helper unions such as `Tool` and `ContentBlock`. One detail needs care: the blocks in a beta response are `BetaContentBlock`, even though an unprefixed `ContentBlock` exists.

The fix is to undo the rename for those names and let the `using` line select the beta versions. Here `messages` is the conversation so far:

```csharp
using Anthropic.Models.Beta.Messages;

var betaParams = new MessageCreateParams   // no Beta prefix
{
    Model = "claude-opus-5-6",
    MaxTokens = 16000,
    Messages = messages,
};
BetaMessage resp = await client.Beta.Messages.Create(betaParams);
```